Ravi built a chart of how many Slack channels each role may configure for Claude. His script measures the length of a list of IDs, and the largest role never rises above 100, even after more channels were assigned.

The script is counting the wrong field. It reads the Compliance API's `ccr_role_channel_assignment_updated` activity from `GET /v1/compliance/activities`, which is emitted when an organization owner or admin sets or replaces the Slack channels that an RBAC (role-based access control) role's holders may configure. On that activity, `agent_ids` is an optional array of the channel-silo agents (IDs like `cagt_...`) assigned after the write, and it is capped at 100 entries.

The uncapped total is in `channel_count`, the number of channels assigned after the write. Ravi should plot `channel_count` and treat `agent_ids` as a list that may be partial or absent.